**If Claude Code ran for hours while I was away, how carefully do I need to check its work? Same quick look I'd give a session I watched?**

More carefully than that. The Claude Academy course Claude Code in Action gives a rule for unsupervised runs: verify them in proportion to how little you watched them. A run you saw none of calls for the most thorough review, while one you followed partway needs correspondingly less. The course pairs this with another verification technique, which is using Claude Code hooks to gate turns on real test results.